**Q: My Claude Code mod reads the prompt, the conversation's messages, the session ID, and the agent list. With no real session in a test, where does that data come from?**

A: You supply it with stubs, which are hooks that answer in Claude Code's place. In a test run with `claude plugin test`, these four answer `$.prompt.read`, `$.session.messages`, `$.session.id`, and `$.agent.list`:

```typescript
on('prompt.read', () => ({ value: { text: '...', cursor: 0 } }))
on('session.messages', () => ({ value: [{ role: 'assistant', text: '...', toolUses: [] }] }))
on('session.id', () => ({ value: 'abc123' }))
on('agent.list', () => ({ value: [] }))
```

Whatever sits under `value` is what the call resolves to in your mod. Fill in each `'...'` with the text that your test needs.